**Keeping code and CLI sign-in together on Windows**

For a program on a Windows machine to find a sign-in made with Anthropic's `ant` CLI in a Linux environment, the program should run in that same environment. The setup looks like this: install the CLI with curl, sign in, and then launch your Claude API code from there too.

```bash
curl -fsSL https://platform.claude.com/install/ant.sh | sh
ant auth login
```

The environment in question is Windows Subsystem for Linux, abbreviated WSL.